**Q: Which outside companies are actually using Claude Cowork for real work, beyond testing it?**

Anthropic names three in its guide "Deploying Claude across your organization: How Anthropic uses Cowork": Thomson Reuters, Zapier, and Jamf. According to Anthropic, these are customers running Claude Cowork in production. The guide introduces the names with the word "including", so the three should not be read as a complete list of production customers. These customers supply some of the guide's examples of how to deploy Claude Cowork across a business function, and the other examples come from Anthropic's own finance, legal, sales, and product teams.